The entry cell of the model × effort cost walk is the highest cost-plausible new-generation tier at low effort. The walk is an eval-driven search for a cheaper Claude setup over a grid whose rows are model tiers and whose columns are effort levels. Two further cells lie outside that grid. Above it, the frontier tier's low-effort cell acts as an extension that is probed only after a fail. Below it, the old model at low effort supplies the round-0 diagnostic.